**Telling a coordinator when to spawn and when to start a run**

A few independent, reading-heavy questions suit parallel spawns of a worker agent, each carrying a single self-contained task. Once the questions outnumber what a few spawns can cover, a workflow run that hands each one to the worker fits better. In Claude Managed Agents (beta), the coordinator decides when to use its delegation tools, so this guidance is written in prose that refers to the worker by name. It belongs in the lead's `system` argument, which in the Python SDK can include this line:

```python
"When there are more questions than a few spawns can cover, start a workflow run that gives each to Web researcher."
```